The Files API keeps a Claude request payload small by letting a `file_id` stand in for an uploaded PDF, yet it does not ensure that a large PDF goes through. Requests with large PDFs can fail before the page limit is reached even with this route. Try dividing the document into sections. For large files, downsampling the embedded images can also help, because each page is processed as an image.